**Role session reuse for AWS roles in Claude Tag**

Role sessions in Claude Tag's federated agent access supply the AWS credentials that Claude uses for a connected IAM role. Claude can reuse a session's credentials for the same agent until shortly before they expire. One agent isn't limited to a single session and can hold several at the same time. When AWS keeps answering requests with 403, Claude signs in again within about five minutes; that is current behavior and may change.